Model choice can preserve zero data retention after the Claude API reports that data retention must be enabled. Instead of turning on 30-day retention for a workspace, an organization can switch to a model with no retention requirement, and Claude Opus 5.5 is such a model. If the goal is specifically Claude Opus 5.6 without retention, the organization can look into whether it can become eligible under legacy zero data retention (Legacy ZDR).